Three Claude models allow exactly one thinking configuration: Claude Opus 5.5, Claude Opus 5.6 and Claude Sonnet 5.6. Code that tries to turn thinking off for them, or to set a number of thinking tokens, receives an HTTP 400 response from the Claude API instead of an answer. The two rejected settings are `disabled` and `budget_tokens`. To fix such a request, remove the rejected setting and either send `thinking: {type: "adaptive"}` or drop the `thinking` parameter altogether, since adaptive thinking is what these models run when the parameter is absent.